**Checklist: moving to a newer release of the `anthropic` crate**

Use this list when a Rust project that calls the Claude API updates the Anthropic Rust SDK.

**1. Read the version number with the beta in mind.** Releases follow semantic versioning (SemVer) under Cargo's rules. Until version 1.0, while the SDK is in beta, a minor release may break existing code.

**2. Run tests against the mock client.** The `test-util` Cargo feature, an optional part of the crate, supplies `MockHttpClient`. It returns queued responses and records requests, so a check like this one exercises your use of the SDK's types after the update:

```rust
use anthropic::{
    transport::mock::MockHttpClient,
    types::messages::{Message, MessageCreateParams, MessageParam, Model},
};

#[tokio::main]
async fn main() -> anthropic::Result<()> {
    let api = MockHttpClient::new();
    api.push_message(Message::mock("All good"));

    let params = MessageCreateParams::builder()
        .model(Model::ClaudeOpus5_6)
        .max_tokens(1024)
        .messages([MessageParam::user("Status check")])
        .build();
    let message = api.client().messages().create(params).await?;

    assert_eq!(message.text(), "All good");
    assert_eq!(api.last_request().json()["max_tokens"], 1024);
    Ok(())
}
```

The first assertion confirms that the queued text comes back, and the second confirms what the SDK put in the request body.

**3. Note the API version.** Each Claude API request is made under an API version. For the SDK version covered here, the value sent is `2026-10-21`. That figure is stated for one SDK version, so check it again for the release you adopt.

**4. Report what you can't resolve.** If the update exposes a defect or leaves you with a question, file it at https://github.com/anthropics/anthropic-sdk-rust/issues. Suggestions for the SDK are submitted as issues in that repository too.